# If your async tools agent also needs one of these features

Async tools on the Claude Messages API need no beta header of their own. A slow custom tool call is answered with a running result (`status: "running"`), a late result delivers later output, and Claude uses the wait tool to pause. Find your requirement below.

**Tools that come and go during the conversation.** This is supported. A custom tool defined in a `tool_addition` block can have async calls, and withdrawing a tool with `tool_removal` doesn't stop its calls from accepting late results. Keep the wait tool available after the last message whenever the request has a running or late result, or it returns a 400 error.

**Those tool changes plus `compact_20260112` threshold compaction.** When a later `compaction` block has a summary and no call was running at it, you can drop every message before it. Any `tool_addition` or `tool_removal` block among the dropped messages is undone.

**Another model after a refusal.** In a request with the wait tool, a running result or a late result, a listed `fallbacks` model without async tools support causes a 400 error. Choosing `fallbacks: "default"` makes the API skip such models, but the refusal stands if no fallback is left for its category. Client-side fallback targets need support too.

**Server tools, the MCP connector or programmatic tool calling.** They can appear in the request, with limits. Their calls can't be async.

**A machine-readable answer.** Structured outputs work, but Claude can end its turn with a call still running, so the JSON may be interim. Include a schema field saying whether the work has finished, or check your running calls before accepting the response as final.